Summarizing hundreds of live web pages overnight calls for two things from Claude: a way to fetch the pages and a way to process many requests without waiting for each reply. The two are compatible. Web fetch is a server tool, and all server tools work in asynchronously processed bulk requests, namely advisor, code execution, MCP connectors, tool search, web fetch and web search. The bulk mechanism that accepts them is the Message Batches API.